**Workspace endpoints in the Claude platform's beta organization API**

The beta organization API on the Claude platform manages Workspaces through five operations spread over three paths.

```
GET  /v1/organizations/workspaces                          List Workspaces
POST /v1/organizations/workspaces                          Create Workspace
GET  /v1/organizations/workspaces/{workspace_id}           Get Workspace
POST /v1/organizations/workspaces/{workspace_id}           Update Workspace
POST /v1/organizations/workspaces/{workspace_id}/archive   Archive Workspace
```

The shortest path, `/v1/organizations/workspaces`, stands for the whole collection. A `GET` there lists Workspaces, and a `POST` there creates one. Adding `{workspace_id}` narrows the request to a single Workspace, and the method again decides the action: `GET` retrieves that Workspace and `POST` updates it. Archiving has a path of its own, formed by appending `/archive` to the Workspace's path, and it is also called with `POST`.

Creation and update each have a matching type for inference data privacy settings. `BetaInferenceDataPrivacyCreateParam` states where the Workspace's retained inference data and transcript copies go, and whether Anthropic's human review applies. `BetaInferenceDataPrivacyUpdateParam` covers the same subjects but expresses them as changes: to where the retained inference data and transcript copies go, and to whether Anthropic's human review applies.

Neither object accepts null for a member. In the create object, a member that the caller does not want to set is omitted instead. In the update object, omission has a defined meaning: whatever member is left out stays unchanged on the Workspace.